**Decision guide: which jobs suit the Agility CMS connector?**

The Agility CMS connector, found in the Claude marketplace on claude.com, is an MCP server: it hands an AI assistant authenticated access to a user's Agility CMS instances. It is meant for developers and marketers who would rather describe a task in natural language than work through admin screens, whether the task is modeling content, authoring pages, publishing updates or managing media. The listing suggests six uses, matched here to the starting point.

- **A written spec exists.** The assistant can scaffold content models from it.
- **A brief exists.** Landing pages can be composed from it.
- **Content runs in several locales.** A cross-locale audit is a suggested use.
- **Code needs types.** TypeScript types can be generated from the schema.
- **Product data sits in spreadsheets.** It can be migrated into product catalogs.
- **A new site is needed.** The listing proposes building a Next.js site with its content models in a single conversation.

Several of these jobs center on models. The server's model and container tools include `get_content_models` and `get_content_model_details` for content models, and `get_component_models` and `get_component_model_details` for component models. They also include `save_component_model` and `save_container`.

A job that ends in publishing or removal includes a confirmation step, because the listing says destructive actions are gated. Publishing and unpublishing each ask for explicit confirmation, and a delete requires typing DELETE. If the client supports MCP elicitation, these prompts appear in the user's own UI, where the AI assistant cannot answer them by itself.